Ben manages a hotel chain's pricing and is still learning SQL. A bare block of code would not help him much, since he wants to understand it and later switch it from weekly to monthly figures. The `/write-query` skill in Anthropic's Data Analyst plugin tells Claude to present four things. First comes the complete query in a SQL code block with syntax highlighting. Second is a brief explanation of what each CTE (a named WITH step) or section does. Third are performance notes, if relevant, covering expected cost, partition usage and potential bottlenecks. Fourth are modification suggestions for common variations, such as a different time range, different granularity or additional filters. Ben's move from weeks to months is a granularity change, one of the variations those suggestions address.